# Decision guide: does a per-item task suit programmatic tool calling?

Programmatic tool calling is a stable Claude API feature in which Claude calls your tools from code running in a code execution container. Confirm the prerequisites first: code execution tool version `code_execution_20260120` or later, and a supported model such as `claude-opus-5-6`. Claude Haiku 4.5 accepts those tool versions but doesn't support the feature.

**Is one tool called for many items?** If so, a loop fits. Traditional tool use costs one model round trip per item, N in all, and batch processing in code cuts that to 1. Claude can write Python of this shape, where `query_database` is your tool, `regions` is a list of names and `results` is a dict:

```python
for region in regions:
    rows = json.loads(await query_database({"sql": f"<sql for {region}>"}))
    results[region] = sum(row["revenue"] for row in rows)
```

The arguments go in as a dict, and the JSON string that comes back is parsed with `json.loads`.

**Is the raw data large and the answer small?** The loop works through big result sets before control returns to Claude. Printing only a conclusion, such as the top region, saves the tokens that the rows would have consumed.

**Can your client answer pauses?** It still has to execute the tools. Each time a response arrives with `stop_reason: "tool_use"` and a `tool_use` block whose `caller` names a code execution version, the code is waiting for your results.

**Do you need to inspect the run?** On completion, the `code_execution_tool_result` block's `content` is a `code_execution_result` object. Its `stdout` carries the printed conclusion, and it also has `stderr`, `return_code` and a `content` array. A successful run can show an empty `stderr` and a `return_code` of 0.